Six volunteers in a hospital system's scheduling department spent a quarter testing an AI tool and loved it. When the same tool reached the other clinics, results were uneven, and the program manager wondered why the early success hadn't carried over.

Anthropic's article "Deploying AI from pilot to production" (September 14, 2026) offers an explanation. It argues that pilots are designed for success. Teams are handpicked, often for enthusiasm and capability, and they work on a defined scope with clear timelines. Pilot budgets are often protected and insulated from normal organizational dynamics. In Anthropic's view, these features make a pilot unrepresentative of the conditions under which AI programs run in production. The program manager can check her trial against that list: who was chosen, how narrow the scope was, and whether the budget was shielded.